The "If NO Interim Analyses" branch of Section 9.4.6 in Anthropic's clinical-trial-protocol skill (anthropics/healthcare) has the protocol declare that there are no formal efficacy or futility analyses and that the study continues to full enrollment unless safety concerns arise. Safety is still monitored. Investigators watch it continuously, and a Data and Safety Monitoring Board (DSMB) or Safety Monitoring Committee (SMC) reviews aggregate data at a frequency the protocol states, operating under a charter. The DSMB may recommend termination.